The CTO of a weather-briefing startup hands a developer a ticket: arrange for Anthropic to stop holding prompts and replies once a request completes. The product's web version calls the Claude API, while a second deployment runs on Claude Platform on AWS, and the developer doesn't know where to send the request.

The arrangement is zero data retention (ZDR), and the contact depends on the platform:

* **Claude API:** the Anthropic sales team, at https://claude.com/contact-sales.
* **Claude Platform on AWS** and **Claude Models on Google Cloud (Anthropic managed):** the customer's Anthropic account representative.

So the ticket splits in two: sales for the Claude API deployment, and the account representative for the AWS one. On all three platforms, ZDR is enabled for each organization by the Anthropic account team. Claude in Microsoft Foundry has its own guidance, titled "Legacy ZDR on Claude in Microsoft Foundry."